A catering manager, Lucille, tells Claude on her Android phone "wake me at five" and "tell them we're late," and the results don't always match what she meant.

Claude for Android can set alarms and timers, create calendar events, and draft messages and emails through her phone's apps. It does best when the request names the type of action and includes details such as recipients, dates, times, and durations. For alarms, she should specify AM or PM and any recurring days: "Set an alarm for 5 AM every Friday and Saturday." For timers, saying what the timer is for helps with labeling: "Start a 40-minute timer for the roast." For messages: "Draft a text to the venue coordinator saying we'll arrive at 3 PM."

She should always review content in the destination app before sending or saving. These actions are supported on all Claude plans.